Quality Score (search) is described by the performance-report skill in Anthropic's knowledge-work-plugins marketing plugin as Google's relevance rating on a 1-10 scale, showing alignment between ad, keyword and landing page. The same paid advertising table defines frequency as the average times a user sees the ad, a signal of ad fatigue risk. View-through conversions are conversions from users who saw an ad but did not click, and they show display or awareness campaign influence.